**Worked Example: Matching a Meeting Follow-Up to Tana's Tools in Claude**

Suppose a project lead keeps meeting records in Tana and has connected it to Claude through the Tana listing in the Claude marketplace. The connection makes Tana's action items, decisions, meeting transcripts and typed documents usable as context in any conversation with Claude. The lead wants to review a planning meeting and record what comes next. Each step below is paired with the listed tools whose names match it; the pairing goes by name alone.

*Finding the meeting.* The calendar and event tools in the Tana listing include `listCalendars`, `listEvents` and `readEvent`, names that move from calendars to their events to a single event.

*Reading what was said.* For the meeting's transcript, the matching name is `readFullTranscript`.

*Gathering background.* Earlier decisions and documents point toward `contextRetrieval`, with `getItemInfo` and `listEdges` also listed among the tools for items.

*Recording the follow-up.* New action items correspond to `createItems`, and a further meeting corresponds to `createEvent`. According to the listing, new items can be written to the team's knowledge graph, Tana's connected store of team knowledge, without the user leaving Claude.

*Organising the results.* The remaining item and document tools are `pinItem`, `moveDocuments`, `deleteItems` and `manipulateTable`, along with `createArtifact` and `generateImageDocuments`.

Of the five calendar, event and meeting tools used here, four have names about listing or reading, and only `createEvent` has a name about making something new.